A business owner who has connected neither Shopify nor Stripe can still get a sales brief by supplying sales data as a CSV file. The two connections put more signal behind the analysis, but the CSV route yields the same brief that it did before they were added. This option is known as the sales-CSV path, and it remains part of the content-strategy skill in Anthropic's Small Business plugin.